**The `memory` tool on the Messages API: reach and eligibility**

The `memory` tool gives Claude a directory of files that persists across conversations, and the Messages API offers it on all Claude models. Calls to `/v1/messages` that include the tool qualify for HIPAA readiness. They also qualify for zero data retention, although restrictions apply to Covered Models. Storage for the files is client-side: Claude requests each file operation and the application carries it out, so the developer sets how long the stored data is retained.